**Controlling what plugins users can add in Claude Desktop**

Whether users may add their own plugins, and whether they may add their own plugin marketplaces, are two separate true-or-false choices in Claude Desktop managed configuration. Release v1.37937.0 (2026-08-25) introduced a key for each. Individual plugins added by a user are governed by `userPluginUploadsEnabled`, while marketplaces added by a user are governed by `userPluginMarketplacesEnabled`. In a local JSON file or bootstrap remote configuration, the same names appear inside the `plugins` object:

```json
{"plugins": {"userPluginUploadsEnabled": "<boolean>", "userPluginMarketplacesEnabled": "<boolean>"}}
```